How early should a team try another Claude model when cutting costs? The answer turns on measurement. Lacking an eval, the team has no quality score to check a replacement against, and changing models is therefore postponed to the very end as the highest-risk move. Having an eval reverses this, because the team can detect the case in which a more capable model at reduced effort costs less. The early exploration that the eval permits is the model × effort walk.